Exit code `0` together with a line starting `check-gateway: PASS` means an MCP gateway passed its agent identity token test in self-hosted Claude Managed Agents. Exit code `1` means failure, and the line starting `check-gateway:` explains what went wrong. For detail, the output also holds a line for every request sent, showing how the gateway answered. These results come from the `cma-server check-gateway` command.